Count the workspaces that your code must use before you create a Developer API key for the Claude API. If the answer is one, choose that workspace when the Claude Console asks where the key works. If the answer is more than one, choose **Organization** and plan to send the `anthropic-workspace-id` header, naming the workspace, with each request. The setting that holds this decision is labeled **Scope**.